Analysts at a market research company run long sessions in Claude Desktop, and their administrator has been holding back settings changes until Friday evenings so that nobody is pushed into restarting the next day. He wants to publish changes any time and give people three days to finish what they are doing.

The managed-configuration key `relaunchEnforcementHours`, named "Configuration relaunch window" in the app, controls this. It sets how many hours users can keep working after a configuration change that needs a restart. The value is an integer from 0 to 336, the default is 24, and leaving it unset also means 24 hours. It is available from version 1.40609.0.

For three days he sets `relaunchEnforcementHours` to `72`. If he ever needs no grace period, `0` requires the restart at once. When the time is up, a restart dialog blocks the app.